Yusuf manages a boutique hotel and worries that one sharp email from a guest might be ignored by his business report because it involves no large sum and is only one message.

In the business-pulse skill of Anthropic's Small Business plugin, that email would still be surfaced. The pulse has a Watch List section, and its thresholds file sets no numeric thresholds for it. Any escalation or complaint in mail or Slack gets surfaced, with no minimum count or amount.

The file gives the reason: "Severity is contextual; surface and let the owner decide." Cash runway, sales trends and pipeline coverage have red, yellow and green cutoffs, but complaints are not scored that way. The skill puts the guest's complaint in front of Yusuf, and he judges how serious it is.